**Q: I'm pulling together numbers on AI app builders for a write-up. Are there any quarterly growth or paid-subscriber figures for Base44, beyond a total user count?**

Two figures appear in Anthropic's Base44 case study. The first is a growth rate: Base44's user base expanded sevenfold in a single quarter, from June to September 2025. The second concerns paying customers: more than 1,000 new paying subscribers were joining daily. Both numbers sit alongside the case study's headline total of more than 2 million users globally in under six months. Base44, now part of Wix, builds functional applications from natural language descriptions and chose Claude Sonnet as its default model. In your write-up, attribute the figures to the case study and keep the 2025 dates.